**Q: I'm reviewing an action file that Claude generated in the email-agent demo. What is it supposed to contain?**

The action-creator skill in Anthropic's claude-agent-sdk-demos repository has Claude create the file with the Write tool in `agent/custom_scripts/actions/`, and it names five things the file should have:

- Proper imports from `"../types"`.
- A config that is user-specific and not generic.
- A parameter schema with all required fields.
- A handler with error handling.
- Clear success and failure messages.

For orientation, an action is a TypeScript template that the user triggers by clicking a button in chat. Its `config` export holds the metadata and the parameter schema, and its `handler` export is the function that carries out the email operation. Those five items make a workable review checklist.